`claude remote-control --settings` passes a settings file to the sessions that Claude Code's Remote Control server starts. When that file has a problem, such as invalid or malformed JSON, Remote Control does not start, because the sessions would skip part or all of the file. The error gives the file's path and names the problem:

```text
Error: Remote Control did not start, because sessions would skip part or all of the --settings file ./rc-settings.json: Invalid or malformed JSON
```

Correct what the message names, then run the `claude remote-control` command again.